**Q: Surely any token for our operator service account can unlink a customer? The one I have handy is limited to a single session.**

That token won't work. In Linked billing, part of Claude Platform OAuth (a Beta Service), a token of your app's operator service account that's limited to one session can't call the unlink endpoint, `POST /v1/user_profiles/{id}/unlink`. It can't check a customer's status with `GET /v1/user_profiles/{id}` either. Both calls refuse it with `403`, even though the account is the right one for the app in `oauth_app_id`.

Use an access token for the operator service account that isn't limited to one session. Get it from Workload Identity Federation, through a federation rule with the `workspace:developer` scope, which is the default.